A mistyped filter name does not pass silently through the Compliance API on Claude Platform. If a client writes brackets where the endpoint expects a dot, or drops the `[]` suffix from an array filter, the request fails with status 400 and type `invalid_request_error`. For mistakes that close, the response proposes the right spelling: sending `created_at[gte]` yields `Unknown query parameter: 'created_at[gte]'. Did you mean 'created_at.gte'?`. Any other name that the endpoint does not define is also refused with this unknown query parameter error, which identifies the parameter.